The `/product-legal:customize` skill, part of the product-legal plugin in Anthropic's claude-for-legal repository, has a guardrail for editing the product counsel profile: "Never delete a section." When a user asks to "remove" a review category, meaning one of the categories that launches are reviewed against, Claude is to offer to mark it `[Not in scope — route elsewhere]` and to name the plugin or team that picks it up.